A funeral-flowers marketplace is writing a troubleshooting card for new developers, who keep reporting that their local Ruby scripts get locked out of Claude with a 401. They all sign in with the `ant` command-line tool, and each tries remedies in a different order.

For the `anthropic` Ruby gem, through at least version 2.22.0, the usual cause is that the gem never renews an `ant` sign-in once the `expires` time in `ant auth status` passes. The card should list three steps:

1. Run `ant models list`, which renews the sign-in.
2. If that command fails, sign in again with `ant auth login`.
3. If the 401 continues, check whether `ant` and the gem read different folders; `XDG_CONFIG_HOME` is the setting to look at.

Swapping to an API key doesn't belong on the card, since an expired sign-in is still good and only needs renewing.